**Watching MCP log output live while you debug**

Suppose you want to see recent MCP (Model Context Protocol) messages from Claude for Desktop and watch new ones appear while you reproduce a problem. A single terminal command does both, and only the directory changes between operating systems. Linux users run:

```bash
tail -n 20 -f ~/.config/Claude/logs/mcp*.log
```

The macOS version points at the `Library` folder instead:

```bash
tail -n 20 -f ~/Library/Logs/Claude/mcp*.log
```

Leave the command running and check its output for errors.